Rowan is Rocket Money's personal finance agent, built on Claude and reached by text message: a user asks a question in plain language, and Rowan does the work. When Anthropic's Rocket Money case study was written, Rowan was beginning a phased private rollout. The first phase covered its first paying users, and Rocket Money planned to expand access through the second half of the year.